The migration guide is where Anthropic's Claude Opus 4.5 deprecation notice, dated November 23, 2026, points for the remaining work of a move. Changing the model ID, which on the Claude API goes from `claude-opus-4-5-20251101` to `claude-opus-5-5`, is one step; the guide lists the other changes to test before Claude Opus 4.5 retires.